**Removing a file through the Claude API**

A developer who wants to get rid of a file held by the Claude API's Files API sends an HTTP `DELETE` request to that file's path, which is `/v1/files/` followed by the file's ID. The operation is called Delete File, and it appears in the beta part of the Claude API reference. For the example ID `file_011CNha8iCJcU1wXNR6q4V8w`, the request line reads:

```
DELETE /v1/files/file_011CNha8iCJcU1wXNR6q4V8w
```